Long research sessions in a genealogy assistant on Claude Fable 5.2 grow large, so the developer wrote code that trims old tool results, rewrites instructions and deletes stale reminders. The Claude API now answers with `Invalid signature in thinking block` 400 errors, because the edited history is replayed with Claude's thinking blocks.

The way to avoid the error is an append-only transcript, where earlier turns are never altered. Each home-made edit has a replacement:

- New instructions or tool changes go in as mid-conversation `role: "system"` messages or tool-change messages.
- Temporary reminders become turn-scoped `clear_at` reminders, which stay in the history and are never deleted.
- Trimming is left to server-side context editing.
- Shrinking a long session uses summary-only compaction.

The same error applies on every account to Claude Mythos 5.2, Claude Opus 5.6 and Claude Sonnet 5.6.